A mobile developer is tired of explaining the project's layout and her folder's naming rules every time she starts working with Claude Code. She would like it to know these things already.

CLAUDE.md files solve this. They are context files that Claude Code reads automatically at the start of every session. Anthropic describes two levels: a root file for the big picture, and subdirectory files for local conventions. The project overview therefore goes in the root CLAUDE.md, and her naming rules go in a CLAUDE.md inside her folder. Anthropic attaches a caution: because the files load in every session regardless of the task, they should stay focused on what applies broadly, which prevents them from becoming a drag on performance. Specialized workflows that only some tasks need are better placed in skills, which load on demand.